Deciding whether a subagent should stay or be replaced by a skill plus tools comes down to whether the folded version can match or beat it. Anthropic's October 22, 2026 article on folding subagents labels this the "folded in vs kept" comparison. After one subagent has been folded, the new skill and its tool descriptions can be refined over repeated rounds against an existing eval, using the Claude API skill `/claude-api hillclimb`.